A café owner commissioned a custom typeface for her menus and would like the captions on her promo reel to use it too. The `--font` flag of `quickdesign video subtitle` cannot take it. QuickDesign's subtitle command runs on fal, the service that renders the captions, and fal pulls fonts only from fonts.google.com. For that reason the QuickDesign skill's auto-subtitle reference, in the anthropics/claude-plugins-community repository, tells Claude not to pass any name to `--font` that is not a Google Font. When a user asks for a custom font, Claude is to fall back to a similar Google Font instead. Names the reference lists include Montserrat, Inter, Poppins and Bebas Neue.

If Poppins is the closest match to her typeface, the command looks like this:

```bash
quickdesign video subtitle ./final.mp4 \
  --style tiktok \
  --font Poppins \
  -o ./final-custom.mp4 --wait
```